Suppose a team shortens the prompt in its Claude API application, sees a quicker response, and pays nothing extra. Those two observations cover time and money, and neither shows whether the answers are still as good, since a timing says nothing about quality. Only a run of the project's eval (the test that scores answer quality) can show that quality held. Declaring the edit harmless before that run is the mistake known as calling a change free or safe. When a project has no eval, such a change remains a proposal and its timing is labeled "quality not checked".